**Getting a new access token for a linked customer**

A customer's access token in Claude Platform Linked billing (Claude Platform OAuth, in beta) expires, so the app trades the customer's refresh token for a new pair. The request presents the customer's refresh token under `refresh_token`, with `grant_type` set to `"refresh_token"`. It also proves which app is asking: `client_id` holds the `clid_...` ID, `client_assertion` holds a JWT from the app's identity provider, and `client_assertion_type` is `urn:ietf:params:oauth:client-assertion-type:jwt-bearer`. All of this travels as JSON in a POST to the token endpoint at `https://auth.claude.com/v1/oauth/token`.

```python
import httpx2  # comes with the Anthropic SDK

response = httpx2.post(
    "https://auth.claude.com/v1/oauth/token",
    json={
        "grant_type": "refresh_token",
        "refresh_token": refresh_token,  # from your secret store
        "client_id": "clid_01ABcDeFgHiJkLmNoPqRsTuV",
        "client_assertion_type": "urn:ietf:params:oauth:client-assertion-type:jwt-bearer",
        "client_assertion": jwt,
    },
    timeout=httpx2.Timeout(10, connect=2),
)
```